**When direct AWS connections ignored your CA settings**

On older Claude Code releases, a direct connection to AWS skipped your CA certificate configuration for several Amazon Bedrock requests and relied solely on the runtime's default certificate store. The requests involved were token counting, model discovery, STS and SSO credential resolution, and the Bedrock setup wizard's verification and model checks. Your CA configuration reached them only if a configured proxy carried the traffic. That behavior belonged to versions earlier than v2.1.260.